The first draft of a brewery's batch-logging agent calls the API after each single click result and never stores what Claude said. Its author, working in Python with the computer use tool (`computer_toolset_20260801`) on the Claude API, wants to know the right order of steps once a response arrives.

Anthropic's sample agent loop does the same things on every iteration:

```python
messages.append({"role": "assistant", "content": response.content})
tool_results = process_tool_calls(response)
if not tool_results:
    return messages
messages.append({"role": "user", "content": tool_results})
```

First, Claude's turn goes into the conversation history. Next, `process_tool_calls`, the application's helper, runs the requested desktop actions in order and collects their results. An empty result list means the task is complete, so the loop returns. Otherwise all results travel back together in a single user message. Answering piecemeal fails: a request that leaves any `tool_use` block of a batch unanswered is rejected with an `invalid_request_error`.